`verify_changes(file_path)` is an example Python helper to run after Claude edits a file with the Claude API's text editor tool (`str_replace_based_edit_tool`). For `.py` files it reads the bytes and parses them with `ast.parse` to detect syntax errors. Other file types get a message saying no checks are defined. `OSError`, `SyntaxError` and `ValueError` are caught and turned into a failure string.

```python
def verify_changes(file_path):
    """Run tests or checks after making changes."""
    try:
        # For Python files, check for syntax errors
        if file_path.endswith(".py"):
            with open(file_path, "rb") as f:
                ast.parse(f.read(), file_path)
            return "Syntax check passed"
        return "No checks defined for this file type"
    except (OSError, SyntaxError, ValueError) as e:
        return f"Verification failed: {e}"
```